Marek comes back from a long leave and tries to link GitHub to Claude Code cloud sessions from his terminal. He types `/web-setup` in the Claude Code CLI and gets "Not signed in to Claude. Run /login first." He clearly remembers signing in on this laptop before he left.

The message means the CLI has no valid claude.ai sign-in at the moment. An earlier sign-in that has since expired can cause it, so Marek's memory may well be right.

Inside Claude Code, he runs:

```text
/login
```

He signs in with his claude.ai account, since authenticating with an API key doesn't count for `/web-setup`. After that he runs `/web-setup` again.